**Retiring a pilot project in the wrong order**

A team ran a Claude Managed Agents pilot through the Anthropic Terraform provider: a vault, a memory store with `anthropic_beta_memory` documents, and an `anthropic_beta_deployment`. When the pilot wound down, an engineer archived the vault and the memory store outside Terraform. Several consequences followed.

The deployment's next run failed, and retrying couldn't help because its vault was archived. The API paused it. The read-only `status` attribute showed `paused`, and `paused_reason` gave the cause. Terraform doesn't resume a paused deployment, so continuing the pilot would have meant fixing the vault problem and then unpausing the deployment.

The next plan warned that the vault was gone and proposed to create it again, which is how the provider treats objects deleted or archived elsewhere. Had the object been a service account, a workspace service account, or a federation resource, a federation profile or login without `org:admin` would have seen an error in place of that warning.

The team then ran `terraform destroy`, which succeeded. The memory store survived it, with the documents still inside, because Terraform stops managing a store once someone archives it. The cleanup took two API steps: listing stores with `include_archived` to find the ID, and deleting the store.

Those documents held notes that the agents had written during sessions. Terraform hadn't overwritten them in earlier applies because each agent-owned `anthropic_beta_memory` resource carried `lifecycle { ignore_changes = [content] }`. Without that line, a configuration that also manages the content can overwrite what agents write.